Retrying a refused request on another model, done in your own code after the Claude API returns `stop_reason: "refusal"`, is supported on twelve models. The Fable models are `claude-fable-5-2`, `claude-fable-5-1` and `claude-fable-5`. The Mythos models are `claude-mythos-5-2`, `claude-mythos-5-1` and `claude-mythos-5`. Opus is covered by `claude-opus-5-6`, `claude-opus-5-5` and `claude-opus-5`. The list is completed by `claude-sonnet-5-6`, `claude-sonnet-5-5` and `claude-haiku-5-5`.